**Q: My Claude API Workspace update came back with `baa_confirmation_required`. Did part of it go through, and is there a flag I should add?**

Nothing went through; the request changed nothing. Update Workspace (`POST /v1/organizations/workspaces/{workspace_id}`) returns this code, with HTTP status 400, in `error.details.error_code` when your organization has a Business Associate Agreement (BAA), which does not cover Enterprise Frontier Safeguards.

The way forward is the Claude Console rather than a modified API call. Make the change there, and confirm that no protected health information (PHI) will be sent to the Workspace.